**The iOS 14.5+ download guardrail in `virtual-agent/ios`**

Among its hard guardrails, the `virtual-agent/ios` skill of the partner-built Zoom plugin includes one about downloads: "Handle iOS 14.5+ download behavior where needed." It applies to Zoom Virtual Agent integrations that run in a `WKWebView` on iOS. The rule names a version range, iOS 14.5 and later, and carries the condition "where needed". The skill is published in Anthropic's knowledge-work-plugins repository.